**Where Claude plugins can be used**

Claude plugins, which are packages of skills, connectors, and sub-agents, can be added and used in three places: chat on the web, the Chat tab in Claude Desktop, and Claude Cowork. A plugin added on the web or in Claude Desktop is saved to the user's account and not to the computer. It therefore follows the user to chat, to Cowork, and to Claude Code in the terminal, provided Claude Code is signed in with the same account.